No single team can respond as fast as frontier AI capabilities are advancing, in Anthropic's assessment. Alongside that judgment, Anthropic holds that public-sector defenders, open-source maintainers, researchers, vendors, and developers each have a part in the response. These two points form the stated basis of what Anthropic's cybersecurity solutions page titles "Anthropic's commitment to cyberdefense."